**No organization-wide allowlist on Anthropic-hosted environments**

An admin who wants one enforced network allowlist for every Claude Code cloud session will not find it on Anthropic-hosted environments, which have no such organization-wide list. Anthropic's November 23, 2026 guide to securing coding agents gives a different route to a locked result, one that developers can't change: let the organization's own network boundary decide which connections are possible. The feature that makes this possible is self-hosted environments, which the guide lists as being in public beta.